An administrator deletes a contractor from a Claude Enterprise organization on Friday and finds the name in the member list again on Monday. A likely explanation is that the contractor's account at the identity provider was never disabled and they signed in once more. For organizations whose identity provider manages membership, the removal has to be done in that provider and nowhere else. The mechanism that can restore a removed member at their next sign-in, as long as the identity provider account remains active, is automatic provisioning.